**`Not run · auto mode's check had no usable answer`**

This dim row appears under a tool call in an interactive Claude Code session when the model that auto mode uses to classify actions is unavailable. It stands in for the longer "temporarily unavailable" message. The row can also replace a message saying that the server gave no verdict or, outside a remote session, one starting `Auto mode could not evaluate`. Press `Ctrl+O` to read the underlying message in the transcript viewer. Before v2.1.296, the message appeared as a red error.